A developer maintaining a company's internal starter kit for Claude chatbots on Amazon Bedrock gets the same question from each new team: when should traffic be held to one part of the world, and what does that cost?

On the `bedrock-runtime` endpoint, the answer is regional endpoints (CRIS). They guarantee that data is routed through specific geographic regions, so they are required for any application with data residency or compliance requirements. Global endpoints route dynamically and suit applications whose residency is flexible.

The price is a 10 percent premium over global endpoints on Claude 4.5 and later models outside AWS GovCloud. To go regional, a team replaces `global.` with a regional prefix that its model takes and sends the request to an AWS region the prefix covers. For Claude Opus 4.6, `us.anthropic.claude-opus-4-6-v1` pairs with `us-west-2`.